A ferry operator runs three small booking agents, written in Python, TypeScript, and C#. The platform lead wants custom handling in each one whenever the timetable function fails, before Claude reads the failure.

All three use the tool runner, the beta Claude API SDK helper that executes tools and normally passes their errors straight to Claude. In Python, calling `runner.generate_tool_call_response()` inside the loop returns the tool results ahead of sending. TypeScript offers the same through `runner.generateToolResponse()`. Either call lets the code stop execution early or apply its own error handling.

C# exposes no hook of this kind. There the control sits in the tool body, which throws `BetaToolError`. The runner turns it into a `tool_result` with `is_error: true` and the supplied content:

```csharp
throw new BetaToolError($"Timetable service unavailable: {ex.Message}");
```